**Brand guidelines as required context for Claude**

Brand or style guidelines are the required context when creating brand assets with Claude. The user tells Claude which materials are needed and uploads the guidelines, for example as a style guide PDF. Claude relies on that document to match the brand's exact visual identity, including typography, colors, spacing and overall aesthetic.